A recruiting-outreach tool plans to generate client sign-up links from whichever Anthropic account its build scripts already hold a key for. Nobody has checked how that account is configured.

For end customers (the vendor's clients) applying to Anthropic for zero data retention (ZDR) on Covered Models, the organization that creates user profiles and enrollment links has to pass three tests. It must be on the Claude API, it must be set to **Customer use** in the Verification Portal, and it must be without HIPAA readiness. Failing any one of them rules the organization out. The usual choice is the organization that serves end customers, so the team should check that one first instead of defaulting to the account in its scripts. If the company has no organization that meets all three conditions, it asks its Anthropic account team.